**Comparing three ways to govern future workspaces under EFS**

An organization using Enterprise Frontier Safeguards (EFS), in beta on Claude Platform, can leave new workspaces unconstrained, constrain them loosely or constrain them tightly.

The first approach is to set no policy. Setup is complete without one, because **Policy for new workspaces** is optional. Whoever creates a workspace then selects **Enterprise Frontier Safeguards**, storage and any key at that moment.

The second approach requires a kind of control. The policy can demand customer-owned storage, meaning a bucket of your own, or a customer-managed key, meaning an encryption key that you create in your own key management service and register with Anthropic. It doesn't single out a particular bucket or key.

The third approach names the resource, so that new workspaces use one specific bucket or one specific key. Attaching a key to a workspace is permanent, and a bucket's tie to the organization should be treated as permanent once a workspace uses it, so a named resource deserves review before it becomes the standard.

Independently of storage and keys, the policy's **Who reviews flagged cases?** setting can require that Anthropic Human Review is on or that it is off.

A policy suits an organization that wants new workspaces to use EFS controls with settings selected once, at the organization level. Under the second and third approaches, the bucket must be added or the key registered before the policy requires it. Otherwise no one can create a workspace that keeps Sealed Safety Data, which is the encrypted record of prompts, responses and model reasoning.